Amir is a bookkeeper who looks after a growing dental group. He needs to review tax settings for many employees together, change a number of them, and record tax choices for the company. He asks whether Claude's link to their payroll platform reaches tax data at all.

The group uses Check, a US payroll infrastructure platform, and the Check server for Claude manages tax parameters and filings through the Check Payroll API. Its Claude marketplace listing includes four tax-related tools:

```
bulk_get_employee_tax_param_settings
bulk_update_employee_tax_param_settings
bulk_update_exemptible_taxes
create_company_tax_elections
```

The first two share a subject, employee tax parameter settings, with one named for getting them and the other for updating them. Three of the four carry the `bulk_` prefix. The last, `create_company_tax_elections`, is named for the company rather than the employee.